A developer who wants a coding agent to handle testing in a repository can find a plugin for that job in the Claude marketplace. Its listing says that Claude reads the repo, suggests what should be tested, and writes only the tests the developer has approved. When tests fail, the listing says, Claude triages them "without weakening the checks." The plugin is Kane CLI Agent Tests, at claude.com/marketplace/plugins/kane-cli-agent-tests.